# Decision guide: which MCP mechanism fits the need?

This guide covers Model Context Protocol (MCP) version `2026-07-28`, in which a host application creates clients and each client communicates with one server.

**The server needs something from the user to finish a request.** Use elicitation, delivered within a reply. The server answers the request with an `InputRequiredResult`, for example one carrying `elicitation/create`. The host asks the user, the client repeats the original request with the input included, and the server then returns its response.

**The design calls for sampling or roots.** Avoid both in a new implementation. Their requests arrive through the same `InputRequiredResult` mechanism, but they are deprecated as of protocol version `2026-07-28`.

**The client wants to hear when a resource changes.** Open a `subscriptions/listen` stream with the resource URIs of interest. Without that stream, resource update notifications are not received. The request names subscriptions such as `resourceSubscriptions` and `toolsListChanged`. The server confirms with `notifications/subscriptions/acknowledged` and afterwards streams `notifications/*` messages that carry a `subscriptionId` tag.

**The feature is not in the core protocol.** Negotiate it. MCP keeps its core to the minimal required functionality and lets additional capabilities be negotiated as needed, with protocol extensions as one route. Servers and clients can therefore gain features progressively and evolve independently while backwards compatibility is maintained.

| Need | Mechanism |
| --- | --- |
| User input during a request | `InputRequiredResult` with elicitation |
| Resource updates | `subscriptions/listen` with resource URIs |
| Functionality beyond the core | Negotiated capabilities and extensions |
| Sampling or roots | Deprecated, not for new implementations |